Armando Costa is building an admin panel for a marketing agency and has reached the screen for changing an existing person's membership in a Claude workspace. Out of habit from other projects he typed a different verb for edits, and he stops to check which method this API expects.

In the Claude API's beta organization endpoints, Update Workspace Member uses POST:

```
POST /v1/organizations/workspaces/{workspace_id}/members/{user_id}
```

Armando fills in `{workspace_id}` with the workspace and `{user_id}` with the person being changed. POST also appears in Create Workspace Member, so the path is what tells the two apart. Create posts to `/v1/organizations/workspaces/{workspace_id}/members`, while Update posts to the longer path ending in `{user_id}`. That longer path is shared with Get Workspace Member (GET) and Delete Workspace Member (DELETE), so his panel selects the update operation by sending POST.